# Skill usage analytics in the Claude API

The Get Skill Usage endpoint, one of the Claude API's beta organization analytics endpoints, reports how much an organization uses each of its skills. It is called as `GET /v1/organizations/analytics/skills` and returns per-skill usage metrics, sorted by skill name. Two conditions govern access: the organization must be on a Claude Enterprise plan, and the API key must carry the `read:analytics` scope.

## One day of usage

The simplest request names a single day in the `date` query parameter:

```http
GET /v1/organizations/analytics/skills?date=2026-03-10
```

The value is a UTC date written as YYYY-MM-DD, and 2026-01-01 is the earliest one accepted. A separate parameter, `starting_date`, asks for a range of days instead. A request sends one of the two, never both.

## How fresh the numbers are

Usage data typically becomes available one day after the fact, although the lag varies by query. When a date is too recent, the error names the latest day that is available, so the caller knows which day to ask for instead. Published figures are also not final at once: they may be revised by a few percent over the following days, so a number fetched early can differ slightly from the same number fetched later.

## Reading all the rows

Results are paginated with a cursor. `limit` sets the page size, from 1 to 1000, and defaults to 100. To continue, the caller copies the `next_page` field of a response into the `page` parameter of the following request:

```http
GET /v1/organizations/analytics/skills?date=2026-03-10&limit=500&page={next_page}
```

The cursor is opaque, which means that the client passes it back as received and does not build or interpret it.